**The `callout` block and its four kinds**

`callout` is a block type in `differentiation.json`, the baseline file of Anthropic's k12-lesson-differentiation skill.

```
{type: callout, kind: special|student-task|teacher-note|student-note, label, text}
```

`special` marks the one anchoring fact per artifact, the target standard, and typically appears once. `student-task` is for any task students do. `teacher-note` is an aside the teacher reads but does not say aloud. `student-note` is a reminder students read on their worksheet, such as a hint card. A sentence support that students write from is plain text near its task, not a callout.